**Exercise with answer key: six credential URLs, one declared server**

In Claude Managed Agents (beta), MCP (Model Context Protocol) credentials live in vaults: collections that are registered once and then referenced by ID. Each credential, whether `static_bearer` or `mcp_oauth`, is paired with a server through its `mcp_server_url`. This exercise uses server URLs, so it doesn't describe Amazon Bedrock, where AgentCore Gateways replace them.

An agent declares this entry in `mcp_servers`:

```json
{ "type": "url", "name": "tickets", "url": "https://tickets.example.com/mcp" }
```

Which values of `mcp_server_url` are used for this server?

A. `https://Tickets.Example.com/mcp`
B. `https://tickets.example.com:443/mcp`
C. `https://tickets.example.com/mcp/`
D. `https://tickets.example.com/v2/mcp`
E. `https://eu.tickets.example.com/mcp`
F. `https://tickets.example.com:8443/mcp`

**Answers.** Before the comparison, both URLs are normalized: scheme and host go to lowercase, and default ports and trailing slashes are removed.

- A matches, since lowercasing erases the difference in host casing.
- B matches, since 443 is the default port for HTTPS and is dropped.
- C matches once the final slash is stripped.
- D fails because the path differs.
- E fails because the subdomain differs.
- F fails because 8443 is a non-default port.

**Follow-up.** Suppose the session's vault contains only credential F. Does creating the session return an error for the mismatch?

It does not. With no matching credential, Claude Managed Agents tries the connection unauthenticated. If the tickets server insists on authentication, the session emits a `session.error` event of type `mcp_authentication_failed_error`.